Lucía inherited a Claude Code plugin with a folder of single-file prompts that people run by typing a name. She needs to add another shortcut and wonders whether to copy the old pattern.

Those files are commands. A command is a single Markdown file in `commands/` that the user runs by name, and it takes the same frontmatter as a skill. In `my-plugin`, this `about` command runs as `/my-plugin:about`:

```markdown
---
description: Summarize the repository
---

Summarize what this repository does in three sentences.
```

Commands are the older format. A skill, which is a `SKILL.md` file in its own directory under `skills/`, runs by name the same way and can also carry supporting files in that directory. Lucía should write the new shortcut as a skill and keep `commands/` for the files she already has.